# A skill missing from Remote Control and Agent SDK command lists

When a Claude Code skill is absent from the terminal `/` menu, doesn't appear among the commands advertised to Remote Control clients or Agent SDK callers, and returns a `skillOverrides` error rather than running when called by its full name, one settings entry accounts for all three symptoms. The skill has been set to `"off"` in `skillOverrides`, the setting that controls skill visibility:

```json
{"skillOverrides": {"deploy": "off"}}
```